If two people used the same computer login in a third-party deployment on Claude Desktop v2.26454.0 (2026-10-06), the second one to sign in found nothing connected at first. The first person lost nothing, because the app retained their sign-ins for their return. This per-person separation, introduced in that release, covered the sign-ins of both built-in connectors and OAuth connectors.